While writing a thin HTTP client for her fintech team, Aiko has to decide which headers her new function should expose. The function requests an Anthropic-assigned hostname for routing MCP (Model Context Protocol) traffic, and she wants to know what the request accepts.

The endpoint is Create Tunnel, `POST /v1/tunnels`, in the Claude API's Tunnels API. It accepts three Anthropic headers. `anthropic-version` is a string, such as `2026-10-21`. `anthropic-beta` is an array of beta values, and for the Tunnels API it must carry `mcp-tunnels-2026-06-22`. `anthropic-workspace-id` is an optional string.

```
anthropic-version: 2026-10-21
anthropic-beta: mcp-tunnels-2026-06-22
```

Aiko can set the beta value inside her function so callers cannot forget it, and pass `anthropic-workspace-id` only when a caller supplies one. Because the Tunnels API is in research preview, it may change without a deprecation period.